A data analyst feeding daily Claude for Government usage into a line chart finds the dates jumbled, with the busiest day first.

The Analytics API (beta) sorts usage rows by `total_tokens` in descending order unless told otherwise. For rows in date order, she sends `order_by=time` and `order=asc`:

```
starting_at=2026-10-31T00:00:00Z&ending_at=2026-11-07T00:00:00Z&time_bucket_width=1d&order_by=time&order=asc
```

Sorting by `time` works on both the `/usage` and `/cost` paths, but it takes effect only with `time_bucket_width`, the parameter that splits rows by day or hour.

The other `order_by` values depend on the path. Usage accepts `total_tokens` (the default), `output_tokens`, `uncached_input_tokens`, or `requests`. Cost accepts `amount`. The direction comes from `order`, which is `desc` by default or `asc`.